**For our other Claude Tag connections I limit access with allowed websites. Is that also how I control which GitHub repos Claude can get to?**

GitHub follows a different rule. For other connections, the allowed websites setting (the hosts a credential may be sent to) defines which of your systems Claude can call. With GitHub, that job belongs to the set of repositories you granted to the channel, so the channel's repository grants are what you review when deciding Claude's reach. One exception applies: git may still be able to clone a public repository even though you never granted it. Don't assume that leaving a public repository off the channel's grants blocks Claude Tag from cloning it.